# Comparison: `apify-actorization` and `apify-sdk-integration` in the Apify Plugin

Two skills in the Apify plugin for Claude both start from code that already exists, and they are easy to confuse. The difference lies in direction. One turns the project itself into an Actor, while the other brings Apify into an application. An Actor, as the plugin's listing in the Claude marketplace defines it, is a serverless cloud program for web scraping, automation and data processing.

| | `apify-actorization` | `apify-sdk-integration` |
|---|---|---|
| Starting point | An existing project | An existing application |
| Result | The project is converted into an Apify Actor | Apify is integrated into the application |
| JavaScript/TypeScript | SDK with `Actor.init/exit` | `apify-client` package |
| Python | Async context manager | `apify-client` package |
| Other languages | Any language, through a CLI wrapper | Not listed |

Language coverage differs between the two. The actorization skill names three routes, each tied to a language group, and its CLI wrapper route applies to projects in any language. The integration skill names only JavaScript/TypeScript and Python applications, and it relies on the `apify-client` package for both.

Purpose is the other dividing line. A developer who wants an existing project to run as a serverless cloud program on Apify is looking at `apify-actorization`. Someone whose application needs web scraping, automation or data extraction capabilities added to it is describing the stated use case for `apify-sdk-integration`.